30-day retention is the destination for an end customer's Claude requests once a platform may no longer serve them under zero data retention (ZDR), for example after Anthropic declines or withdraws ZDR. The requests that move are those for models under the platform's ZDR terms. Moving them is what it means for a platform to stop ZDR for that customer.